An engineering manager at a logistics firm keeps a list of jobs that her team postpones because they are difficult and would run for a long time. She wants to know whether Anthropic has released a model meant for that kind of job.

The model is Claude Fable 5.2, which Anthropic announced together with Claude Mythos 5.2 in a single changelog entry on claude.com. Anthropic positions Fable 5.2 "for your hardest, longest-running technical work" and describes it as up to 30% faster than Claude Fable 5.1 and 20% cheaper. The second name in the entry, Claude Mythos 5.2, is for cyber and life sciences organizations in Anthropic's verification programs. A logistics team outside those programs would therefore look at Fable 5.2, which is called through the API as `claude-fable-5-2`.